A developer who moves from the terminal-based Claude Code CLI to a local session in the Claude Desktop app can expect the plugins that the organization manages centrally to be there too, available just as in the CLI. When one of those plugins is absent in Desktop, a possible cause is that the desktop app is withholding it under `disableSideloadFlags`.